**Q: I messaged my bot to get a pairing code for Claude Code and got silence. What should I check?**

Check how you launched Claude Code. When a Telegram or Discord bot doesn't respond during pairing, make sure Claude Code is running with the `--channels` flag for that plugin. Channels are a research preview feature that pushes events into a running session, and the flag lets messages to your bot reach that session.

Exit Claude Code and restart with the command for your platform:

```bash
claude --channels plugin:telegram@claude-plugins-official
```

```bash
claude --channels plugin:discord@claude-plugins-official
```

Then start the plugin's MCP server at the Claude Code prompt with `/mcp reconnect plugin:telegram:telegram` or `/mcp reconnect plugin:discord:discord`, and message the bot again.